When the gates open at a theme park, the guest-services app launches a call that preloads its long instructions and, at the same instant, begins accepting visitor questions. The developer wonders whether the sequence matters.

It does. In prompt cache pre-warming on the Claude API, the application sends a `max_tokens: 0` request at startup or on a scheduled interval, and sends real user requests after that request completes. By then the system-prompt prefix is already cached, which can lower time-to-first-token for the first visitor. With the Python SDK:

```python
client = anthropic.Anthropic()

SYSTEM_PROMPT = [
    {
        "type": "text",
        "text": "You answer guest questions about the park...",
        "cache_control": {"type": "ephemeral"},
    }
]

client.messages.create(
    model="claude-opus-5-6",
    max_tokens=0,
    system=SYSTEM_PROMPT,
    messages=[{"role": "user", "content": "warmup"}],
)

# Accept visitor questions only after the call above completes.
```

The cache lifetime still applies, and the default is 5 minutes.